**Finding the Go SDK release for a Managed Agents feature**

Go code that handles the session error types `tool_use_limit_reached_error` and `compaction_limit_reached_error` depends on anthropic-sdk-go 2.5.0, published on 2026-11-02. Several Claude Managed Agents features came before it. Agents received `execution_identity` on 2026-10-14 in 1.81.0. Filtering by thread status, workflows and multiagent configuration shipped on 2026-10-09 in 1.80.0. The `web_fetch` tool config gained `url_sources` on 2026-10-07, in Anthropic Go SDK 1.79.0.